List prices are the yardstick for the daily limit on risk detection in self-hosted Claude Managed Agents. The limit is $2,000 USD per day, and the spend compared against it is valued at list prices. Once that valuation reaches $2,000, checks stop. The bill for the underlying Claude Haiku 5.5 calls is issued by the server's inference provider.